An operations manager at a retail chain had set up a Monday task in Claude Desktop to summarize store reports. Later, IT switched off tasks that run on a schedule. She opens the app, still finds her task listed, and wonders whether it will run next week. The support technician wonders whether the policy failed.

The policy is working. The key involved is `scheduledTasksEnabled`, and Claude Desktop v18.19841.1 (2026-12-01) changed what people see when it is `false`. Scheduled in Cowork and Routines in Code began staying available for as long as a person has tasks saved on the computer. Each page lists those saved tasks with only a Delete button.

The tasks still do not run, so no Monday summary will arrive. What the manager can do is open Scheduled in Cowork and remove the task with Delete.